Moana coordinates a youth sailing club in New Zealand, and the club needs money for new gear. She knows grant funders exist, but searching for them one website at a time takes hours she would prefer to spend on the water. She wonders whether the AI she already uses could help with both the search and the writing.

Community Funding NZ addresses this. It is listed in the plugins section of the Claude marketplace and is made by All Too Human. The plugin gives an AI direct access to a free database of more than 380 New Zealand community grant funders. Because the AI can read that database directly, it can find funders and draft applications. To set it up, Moana uses the "Add to Claude" link on the Community Funding NZ listing.